**Help with writing, testing and shipping code**

Implementing a feature, writing tests and running them, and turning the work into commits and pull requests are the tasks of the Build stage. Automating CI/CD pipelines, configuring environments, and managing deployments belong to the Deploy stage, which follows it. For both groups of work, the Anthropic product to use is Claude Code, a coding agent that reads the repository, edits files and runs commands, and asks for confirmation before potentially destructive actions.